**Q: Claude returned a tool call in my Go app. How do I read its arguments, pick the function, and package the output?**

In the Anthropic Go SDK, a tool call is an `anthropic.ToolUseBlock` in `message.Content`. Choose the function by `block.Name`, decode the raw input JSON from `variant.JSON.Input.Raw()` into a struct, and wrap the output with `anthropic.NewToolResultBlock`, passing the call's `block.ID`:

```go
toolResults := []anthropic.ContentBlockParamUnion{}
for _, block := range message.Content {
	switch variant := block.AsAny().(type) {
	case anthropic.ToolUseBlock:
		var response interface{}
		switch block.Name {
		case "get_coordinates":
			var input struct {
				Location string `json:"location"`
			}
			err := json.Unmarshal([]byte(variant.JSON.Input.Raw()), &input)
			if err != nil {
				panic(err)
			}
			response = GetCoordinates(input.Location)
		}
		b, err := json.Marshal(response)
		if err != nil {
			panic(err)
		}
		toolResults = append(toolResults, anthropic.NewToolResultBlock(block.ID, string(b), false))
	}
}
```

`GetCoordinates` is your own Go function implementing the tool.